If the `report.html` for a Claude app eval links out to trace files instead of showing transcripts, and contains no charts, that is the intended output of the claude-api skill's lighter builder. The single static file still summarizes each variant and lists cases in a sortable table with prompt, tags, split and each variant's primary metric. This builder is dependable as a fallback because every extraction of the skill includes it, under the name `build-report-lite.mjs`.